An amateur astronomer gets a wrong orbital calculation near the end of a long chat and wants to mark that one answer as bad. He wonders whether Anthropic would see only the flawed answer or everything that led up to it.

It is the whole thing. He has used Claude Science with his personal account, and for such users, rating a reply in a chat on claude.ai or in Claude Desktop sends the entire current conversation to Anthropic. Anthropic uses it for future improvements to its products and safety models. This holds when the account is on a Free, Pro, Max, or Ultra plan, or belongs to a Team or Enterprise organization whose admin has turned on **Rate chats**. His rating therefore carries the earlier turns with it, including the data he typed at the start.